Before recommending an AI tool to his clients, Omar, a freelance bookkeeper, wants a map of what it covers. He also wants to know whether longer jobs run start to finish without a person checking in.

Anthropic's Small Business plugin for Claude sorts its 44 skills into seven groups: Finance (12), Sales & leads (8), Marketing (8), Customers & proposals (4), Operations & hiring (5), Briefings (2) and Setup & building (5). Finance is the largest group.

On Omar's second question, eleven of the 44 skills are workflows, meaning they chain other skills together. Two examples are close-month and plan-payroll. These workflows have an approval checkpoint at every step, so a client closing the books would approve each step along the way.